**Q: If my integration deletes a Notion block by mistake, I think it can still be recovered. True? And can I patch a block into a different type?**

True on recovery. In the Notion API, as laid out by the notion-api skill in Anthropic's claude-tag-plugins repository, `DELETE /blocks/{id}` archives the block, which is a soft delete. You restore it with a `PATCH` whose body is:

```json
{"archived": false}
```

Changing the type is not possible. `PATCH /blocks/{id}` updates a block's content with the body `{<type>: {...}, archived?}`, where the key is named after the block's type, but it cannot change the block's `type` itself.